**Q: I'm new to running tool rollouts. For Claude Code at a large company, should we start restricted and open up later?**

That is what Anthropic suggests. Its May 14, 2026 article on Claude Code in large codebases recommends three starting measures for addressing governance questions early: a defined set of approved skills, required code review processes, and limited initial access. Skills are packaged instructions for specific task types that Claude loads on demand when relevant. Anthropic then suggests expanding as confidence builds. The advice responds to questions that arise early in large organizations, especially in regulated industries, such as who controls the available skills and plugins and how AI-generated code gets reviewed.